**`ActionsManager` directories and `ensureLogsDir()`**

`ensureLogsDir()` is a private method of `ActionsManager`, the TypeScript class that loads and runs one-click actions in the email-agent demo of anthropics/claude-agent-sdk-demos (Actions Specification v2). The constructor calls it, and it creates the logs directory with a recursive `mkdir` when the directory is missing. Templates are read from `agent/custom_scripts/actions` and execution logs go to `agent/custom_scripts/.logs/actions`. Both paths are joined to `process.cwd()`.

```typescript
private actionsDir = join(process.cwd(), "agent/custom_scripts/actions");
private logsDir = join(process.cwd(), "agent/custom_scripts/.logs/actions");

constructor() {
  this.ensureLogsDir();
}
```